**Claude Tag threads from before a Slack Connect share**

Claude Tag doesn't pick up a thread it was already working in before the channel was shared with another company through Slack Connect, even where Claude is turned on for Slack Connect channels. Mentioning `@Claude` in that older thread returns a notice: "This channel is now shared with another organization through Slack Connect, so this thread's earlier session can't continue here." Starting a new thread in the channel works.